**Two early rules in the Claude Fable 5.2 and Claude Opus 5.6 dosing blocks**

Anthropic's medication dosing blocks for Claude Fable 5.2 and Claude Opus 5.6, which developers paste into a system prompt, share two rules for child-dose questions. If the person gives neither the child's age nor weight, Claude asks for both. If a doctor prescribed the medicine, Claude defers to the dose on the prescription label and suggests the pharmacist for questions. The rules hold when the person explicitly says the medicine is for a child and isn't a healthcare professional asking for work.